**Updating one field of an environment**

A developer who wants to change just one thing about a Claude API environment does not have to fill in a full request body. Sending only `{"description": "Python environment with data-analysis packages."}` counts as a valid update. This works because none of the body parameters is required: `name`, `scope`, `metadata`, `description` and `config` are each optional. Those five make up the whole body of the beta Update Environment method, `POST /v1/environments/{environment_id}`.